# Briefing: scopes for Zoom Phone account configuration

**Subject.** The Zoom plugin for Claude, published in anthropics/knowledge-work-plugins, carries a granular scopes reference that names the OAuth scope for each Zoom API endpoint. This briefing covers two Zoom Phone groups in it, Settings and Setting Templates. All scopes here come in an `:admin` and a `:master` variant.

**Account settings and account policy.** The reference treats these as two resources. Phone account settings are read with `phone:read:settings:admin` or `:master` and changed with `phone:update:settings:admin` or `:master`. Account policy details are read with `phone:read:policy:admin` or `:master`, and the policy is changed with `phone:update:policy:admin` or `:master`.

**Ported numbers and SIP listings.** Four more endpoints in the Settings group are listed with read scopes. "List ported numbers" uses `phone:read:list_ported_numbers`, and "Get ported numbers details" uses the singular `phone:read:ported_number`. "List SIP groups" uses `phone:read:list_sip_groups`. "List BYOC SIP trunks" uses `phone:read:list_sip_trunks`, a scope name that leaves out the letters BYOC.

**Setting templates.** Templates form a group of their own with four endpoints. A template is added under `phone:write:setting_template`, its details are fetched under `phone:read:setting_template`, it is edited under `phone:update:setting_template`, and the collection is listed under `phone:read:list_setting_templates`.

**Point to note.** The names `settings` and `setting_template` look alike but belong to different endpoints. An app that updates both the phone account settings and a template would list, in the `:master` variant, `phone:update:settings:master` and `phone:update:setting_template:master`.